**Review checklist: write safety in a merchant agent**

The commerce-builder plugin for Claude Code, published in the anthropics/commerce-agents repository, includes a skill named `commerce-merchant-operations`. It is intended for building or reviewing an agent that serves the operators of a store, property, subscriber base or venue, and it describes the repository's reference merchant agent, from flows and staged changes through host approval, metrics, the analysis delegate, store memory, components and marketplace rules. The checks below compare an agent with that reference on how proposed writes, called staged changes, are restricted.

**Id provenance** (`merchant_agent/gates.py`)
- Staging takes a listing id or campaign id only when a tool returned it in the same session.
- A content edit is preceded by a `get_listing` read.
- `apply_change` and `discard_change` take only change ids obtained from staging or from `get_pending_changes`.

**Field restrictions**
- Nothing in `protected_fields` can be staged.
- The price cap reads the fields named in `price_bearing_fields`.
- A free-form listing update carries no field from `listing_update_blocked_fields`.
- Where the domain prices by a monthly fee, a tier price or a nightly rate, the entries were appended to these tuples and the originals were kept.

**Unsupported change kinds**
- A kind of change that the system cannot make raises `ChangeNotApplicable` (`merchant_agent/changes.py`).
- The executor relays that error, and the tool remains registered.

**Audit trail**
- Changes remain queryable after they are applied or discarded.
- Every such change is stamped with the operator taken from `MerchantSessionContext.operator`.
- In production, the host derives that operator from its authentication.